Plugin marketplaces are only partly covered by the Claude Enterprise Plugins API. `GET /v1/organizations/plugin_marketplaces` finds a marketplace's ID, and `GET /v1/organizations/plugin_marketplaces/{marketplace_id}` looks one up. Content can be checked ahead of connection with `POST /v1/organizations/plugin_marketplaces/validate_repository` or `POST /v1/organizations/plugin_marketplaces/validate_archive`. Creating a marketplace, connecting it to a repository and deleting it are not API operations and take place in claude.ai.